**Why progress updates can go missing on Claude Opus 5.5**

If your interface shows users what an agent writes between tool calls, ask the agent in its prompt to limit every such update to one short sentence. The reason is that with some models in Claude Managed Agents (beta), Claude Opus 5.5 among them, longer passages written at those points might never be delivered. The stream then lacks the `agent.message` event that would hold the words, and supplies a textless `agent.thinking` event instead.